A bare `ant apply` is how the agent's definition is changed in the CopilotKit finance assistant quickstart of anthropics/claude-quickstarts. The agent is created once and referenced by ID on every session, so the command is rerun only for such a change. The steps are to edit the file, run the command, and restart the server:

```sh
ant apply
```

Run without arguments, it reconciles every file that the lockfile `claude-lock.json` tracks and publishes a new version of the same agent. The server pins sessions to the lockfile's version.